A developer who wants to learn how Claude can be given a web browser, so that it navigates sites, works with page (DOM) elements, pulls out content and completes forms, can study a working example from Anthropic. The example uses Playwright for browser control and presents a Streamlit interface inside a container. It is called the Browser Automation Demo with Claude and is found under `browser-use-demo` in the GitHub repository `anthropics/claude-quickstarts`. It serves learning and development purposes, and it is explicitly marked "Not for production use".